**Building your own interface over the same agents**

A UI lead at a furniture retailer likes the agents in Anthropic's anthropics/commerce-agents repository but needs her company's own look. She wants to know what a new interface has to match.

The examples separate plumbing from appearance. The package `web-shared` holds the session, streaming and rendering plumbing once. Each app keeps its own components: `components/generative/` has one entry per presentation tool, typed by that app's `lib/types.ts`.

All of these components render the same payload schemas, defined in `shopping_agent/tools/presentation.py` and `merchant_agent/tools/presentation.py`. The retail, travel, telecom and entertainment frontends are therefore four builds of one set of schemas, and a deployment's frontend is a fifth. Her team reads the two `presentation.py` files first, then follows the example apps' pattern of one component entry for each presentation tool.